**Asking about balances and spending in natural language**

Checking a balance, pulling up transaction history, analyzing spending patterns and surfacing financial trends can each be requested from Claude in natural language, that is, in everyday wording. These four uses appear together in a Claude marketplace listing for a connector that links Claude to banking data. The connector that provides them is Grasshopper Bank, an MCP server built for that bank's customers.